**Managed agents and the delegation spectrum**

Managed agents sit at the far end of a spectrum of delegation on Claude Platform: they delegate the whole agent to Anthropic. At the opposite end, the developer writes the tool loop by hand, executing each tool that Claude requests through the API and returning the result. Between them is the tool runner, in beta in the Claude SDKs, which takes over the loop while the developer supplies the tool definitions.